**Two `type` keys, two separate decisions**

Setting up an environment in the Claude Managed Agents beta involves a hosting choice and a network choice, and each has its own `type` key. Hosting, either `cloud` or `self_hosted`, is set by `config.type`. Network access, either `unrestricted` or `limited`, is set one level deeper by `config.networking.type`, and the SDK types define that union's full shapes. Alongside them is a `packages` object. All three belong to `config` in the CreateEnvironment request.